A food truck operator has linked neither his email nor any accounting software, and he assumes a reorder tool would stall halfway. The `restock` skill in Anthropic's Small Business plugin has fallbacks for both gaps. Without a mail connector (Gmail or Microsoft 365), the purchase order (PO) and the vendor email come out as files he sends by hand, which the skill counts as a complete outcome. Without a ledger connector, the coded memo, the record of vendor, PO number, total, expected date and accounting codes, comes out as an import file and a summary alongside the PO. The three-way match of bill against PO against receiving ticket still happens later. He does it by hand, against a record that exists.